Zoom's classic OAuth scope `phone:master` carries APIs for managing Zoom Phone users and their calling plans in sub accounts. For users, it includes Batch add users and Update multiple users' properties in batch. For plans, it includes List calling plans, Assign calling plan to a user, Update user's calling plan and Unassign user's calling plan, plus Assign calling plans to a common area and Assign calling plans to a Zoom Room. The Zoom plugin in Anthropic's knowledge-work-plugins repository lists these in `classic-scopes.md`.